**Stopping Claude's memory across an organization**

An administrator who wants no user's Claude to keep notes between sessions in Claude Desktop on third-party (3P) makes one configuration change for everyone rather than asking each person to pause memory. The change is to put `mcp__memory` into `disabledBuiltinTools`. App version matters for the rollout: Claude Desktop 19.9903.0 and later versions honor the entry, while older versions leave memory running, so devices on older versions need an update before memory actually stops.